**Q: I want a rule that matches all of our Claude Tag agents and nobody else's. Where do I find the value to match on?**

Use your organization's **Subject prefix**. The subject is the `sub` claim of the identity token that Claude Tag sends through Federated agent access, and every one of your agents' subjects starts with this prefix:

```text
wimse://identity.anthropic.com/org/<your organization ID>/agent/
```

Four dialogs show it: **Connect a gateway**, **Connect an AWS role**, **Connect a Google Cloud identity**, and **Connect an authorization server**. If you need one channel's full subject instead, look on that channel's **Advanced** tab in the console. Some subjects belong to an agent that several channels share.